A developer draws a bar showing how full Claude's context window is, and he colors each segment by guessing from its label whether it is occupied or spare. Version 0.3.268 of the TypeScript Claude Agent SDK removed the guesswork. It added `kind` to each category in the `get_context_usage` control response, with the values used, free, buffer and deferred. These match the `context_usage` rows of the `/context` result.

His client had a second ambiguity at connection time: it could not tell whether no approvals were waiting or the CLI was simply older. The same version changed the `initialize` success response to always include `pending_permission_requests`, empty when nothing is pending. An empty value now means that nothing is waiting, and clients can tell that apart from an older CLI.